**Briefing: the `claude plugin eval` changelog entry**

*What was announced.* The claude.com changelog has an entry headed "Test whether a change made a plugin better or worse with claude plugin eval". It introduces a command that evaluates a plugin against Claude Code.

*Why it exists.* According to the entry, the command means that "you can now tell whether a change made a plugin better or worse before you ship it." The timing is part of the claim: the check is intended to come ahead of release, while the developer can still decide what to do with the change.

*How it is classified.* The changelog attaches three labels to the entry:

- Feature: Plugins
- Surface: CLI (command-line interface)
- Department: Engineering

*What the example shows.* The entry includes a picture of a terminal running `claude plugin eval`. One evaluation case appears in it with two scores, 0.33 without the plugin and 1.00 with it. The numbers describe that sample case only, and they demonstrate that a case can be reported under both conditions.

*Where to find the options.* The entry does not list the command's options itself. It directs readers to the built-in help, which displays them when run in a terminal:

```
claude plugin eval --help
```